A C# codebase that routes its long-response calls through `client.Beta.Messages` only to reach a 128k-token output can drop that detour when the model is Claude 4+. The capability is native on those models. With the Anthropic C# SDK, such calls stream from `client.Messages` with `MaxTokens = 128000`, and any header matching `output-128k-*` is not needed for them.